**What does a crop tool for vision work do, exactly?**

*I keep seeing crop tools recommended for Claude Fable 5.1. What should one return, and why would it help when the model already has the picture?*

A crop tool returns a chosen region of the image, cut out and enlarged. With that closer view, Claude Fable 5.1 can examine specific details in greater depth, which matters on complex inputs such as dense charts. The tool also scales test-time compute, meaning computation spent while answering a request, with image tokens. It fits the way Claude Fable 5.1 handles difficult visuals best, which is by analyzing, cropping, and visually verifying in repeated passes.